**Protecting specific users from automatic session deletion**

When certain people's idle sessions in Claude Desktop on third-party (3P) must be kept, a legal hold being one case, the administrator edits their retention periods in whichever source configures their devices. This affects only the app's automatic deletion, so users can still delete sessions themselves and Claude Code still runs its cleanup. Watch for the older name of the task key, `coworkSessionRetentionDays`: edit it where it appears, and edit both names where they appear together. The keys to change are `chatSessionRetentionDays` for chats, `taskSessionRetentionDays` for tasks, and `codeSessionRetentionDays` for Code sessions.